A developer who holds a Claude API key and is unsure which organization it belongs to can ask the API directly. The method is to authenticate with that same key and send `GET https://api.anthropic.com/v1/organizations/me`. The example response shows the organization's `id` and `name`, which answer the question. This call is the beta endpoint known as Get Current Organization.